**I assumed I'd create an Opus agent first and then register it as a tool on my Sonnet agent to get an advisor. Where does the tool definition go?**

Neither step is needed. In Claude Managed Agents (beta header `managed-agents-2026-04-01`), an advisor, meaning a more capable model that the working model consults mid-turn, is neither a tool definition nor a separately created agent. You declare it as one entry in the roster, the list at `multiagent.agents`, next to any specialist agents you have there. In the Python SDK, the argument to `client.beta.agents.create` looks like this:

```python
multiagent={
    "type": "coordinator",
    "agents": [
        {"type": "advisor", "model": "claude-opus-5-5"},
    ],
}
```

At runtime the platform presents that entry to the working model as an `advisor` tool.